The Unreal lifecycle workflow document is part of the Meeting SDK skill in the Zoom plugin, found under `partner-built/zoom-plugin` in Anthropic's knowledge-work-plugins GitHub repository. It lays out a core sequence of five steps for a Zoom Meeting SDK integration in Unreal. The plugin or wrapper is initialized at Unreal project startup. SDK init and the auth sequence follow, using the JWT/signature path. The join/start flow comes third, in-meeting event handling through wrapper event interfaces comes fourth, and cleanup with session and resource release comes last.